Timing calls with a stopwatch script is how one developer has been guessing whether a genealogy research chat reuses its earlier turns. The numbers are noisy and prove little.

Each Messages API response already carries the evidence in its usage data. The chat uses multi-turn prompt caching with `claude-opus-5-6`, placing `"cache_control": {"type": "ephemeral"}` on the system message and on the final block of the final message each turn. The Python SDK prints the counts from the object that `client.messages.create` returns:

```python
print(response.usage.model_dump_json())
```

When the pattern is set up properly, each request shows the following:

- `cache_read_input_tokens` is the number of tokens in the conversation up to the previous turn.
- `cache_creation_input_tokens` is the number of tokens in the new assistant and user turns.
- `input_tokens` is the number of tokens in the new user message, and it is minimal.